**Does context compaction affect getting the workflow back?**

*I spotted `agent.thread_context_compacted` in my Claude Managed Agents session. I was planning to ask the agent for its dynamic workflow afterwards. Problem?*

Possibly, if the event was on the primary thread. In Managed Agents (beta), the agent prints a workflow by writing it out from its own context. After an `agent.thread_context_compacted` on the primary thread, it may no longer have the workflow it started the run with, and so may be unable to print it.

The loss isn't certain, but asking is a paid turn. Should the agent produce something, check its phase names against the run's `workflow_run.created`. Should it fail, no endpoint offers a fallback and a rerun yields a new workflow, so work from the run's events and threads.